Too high is forgiven and too low can be fatal. An OpenAI SDK request to Claude that sends 1.8 is treated as if it sent 1, the top of an inclusive 0 to 1 range. A request that sends 0.7 to Claude Opus 4.7, to any other Claude 4.7 or later model, or to Claude Mythos Preview comes back as a 400 error. Both outcomes concern the `temperature` field in Anthropic's OpenAI SDK compatibility layer, and omitting it on those models avoids the error.